Three platforms let one particular Claude model answer from live web content with citations: the Google managed form of Claude Models on Google Cloud, the Claude API, and Microsoft Foundry. The model in question is Claude Mythos Preview, whose model ID is `claude-mythos-preview`, and the feature is the web search tool. Check a planned Mythos Preview deployment against these three before building on web search.